Three colleagues want to stress the same MCP server for a booking system, and each works differently. Tomás likes a browser, Aiko scripts everything in shell pipelines, and Femi wants a connection that stays open while he runs command after command. They assumed they would need three separate tools.

One package serves all of them. The MCP Inspector (`@modelcontextprotocol/inspector`) can run load tests from three places:

- **The web client**, the default graphical inspector, started with `npx @modelcontextprotocol/inspector`, suits Tomás.
- **The CLI client**, scriptable and machine-readable, started with `npx @modelcontextprotocol/inspector --cli`, suits Aiko.
- **`mcpdo`**, an experimental connection client that the package also installs, connects once and keeps the server open across many commands, which suits Femi.

These clients are built on the same core. The Inspector requires Node.js 22.23.4+, 24.22.1+, or 26.12.1+.